A member data export on a Claude Team or Enterprise plan contains the member's own chats and links to the artifacts they own. The contents of files they uploaded are not included, and the export doesn't yet have a separate folder for Claude Meetings (beta). The artifact links carry a caveat: a member who leaves the organization may not be able to open them.